For company research in Claude, PitchBook clients have several tools whose names state their subject. Deals, investors and financials correspond to `pitchbook_get_company_deals`, `pitchbook_get_company_investors` and `pitchbook_get_company_financials`. People and headcount correspond to `pitchbook_get_team_members` and `pitchbook_get_employee_counts`. Two more, `pitchbook_get_similar_companies` and `pitchbook_get_public_equity_data`, are named for similar companies and public equity data. These seven tools belong to PitchBook Premium in the Claude marketplace.